An excavator rental firm's booking agent reaches the fleet database through the firm's own functions. One afternoon a lookup throws an error and the whole client stops. After a redeploy, it doesn't pick up pending calls either.

The developer had used the basic Claude Managed Agents streaming loop for custom tools (client-executed functions) in TypeScript, which has no recovery logic. It doesn't cope with a dropped stream or a restart, and a tool error or a failed `client.beta.sessions.events.send` stops it.

The Managed Agents reference custom tool loop handles all of these failures. It keeps each call's state from the session's own events so it can reconnect or restart, and it retries failed sends. It requires `@anthropic-ai/sdk` 1.19.0 or later. A tool that was running when the process died runs again, so the firm's booking function has to be safe to repeat.